To avoid being asked the same question next session, an advisor can paste this line into Settings → General → Instructions for Claude: "For the [household] household, treat [system] as the book of record for the liquid book and IPS target. Don't ask me to choose again for this household." The pasting is the advisor's job, as those settings are not writable by Claude, which may neither volunteer to store the choice nor claim it did. The offer leads the reply taking the advisor's answer, ahead of any read of the named platform, under the alts-brief skill of Anthropic's Claude for Financial Advisors plugin.